**Clearing the managed-lock sandbox warning in Claude Code**

The warning in `/status` and `claude doctor` that sandbox `allowRead` or `allowedDomains` entries are ignored names a settings file. It appears because managed settings set `allowManagedReadPathsOnly` or `allowManagedDomainsOnly`, and it goes away once you remove those entries from the named file. Removal isn't always the right choice. When the file is shared, as a project's `.claude/settings.json` is, you can leave the entries in place for teammates who have no such lock and let the warning keep showing.